`is_error` is the flag that marks a failed tool execution in the Claude API. It belongs on the `tool_result`, the reply your code sends after running a user-defined tool that Claude requested:

```json
"is_error": true
```

Pair the flag with an informative error message. On receiving it, Claude (Claude Opus 5.6, for example) will typically acknowledge the error and then either try a different approach or ask for clarification.